# Worked example: a sales representative starts using Salesforce in Claude

This hypothetical example follows a sales representative, Dana, through her first use of Salesforce in Claude, the Claude plugin for working with Salesforce. The capabilities and steps are those described in the claude.com changelog.

Dana wants to prepare for a customer call from Claude. Her admin acts first by connecting Salesforce for the whole organization. Once that is done, Dana opens Customize > Plugins, adds the plugin, and signs in with her own Salesforce account. A colleague who wants the plugin does the same with his own account.

With the plugin added, Dana has four kinds of task open to her from Claude. She researches the account that she is about to speak with and then gets ready for the call. Later she checks her pipeline, and when the call is over she updates Salesforce from Claude.

All of this takes place within Dana's existing Salesforce permissions. Her colleague, signed in as himself, works within his own. If the two hold different permissions in Salesforce, the plugin operates within a different set for each of them.

The skills in Dana's plugin extend past sales. The sales skills were built by Salesforce, and the general availability release added skills for Marketing, Revenue Cloud, and B2B Commerce alongside them.